**Q: Which dependencies belong in `package.json` for an MCP TypeScript SDK v2 server?**

Use `@modelcontextprotocol/server` and `zod` at `^4.2.0` or later. The quality checklist in the mcp-builder skill's Node/TypeScript SDK v2 guide (anthropics/skills) says explicitly that the project should depend on `@modelcontextprotocol/server` and not on `@modelcontextprotocol/sdk`, which is the v1 package.

```bash
npm install @modelcontextprotocol/server zod
```

The checklist applies to your source files as well. There should be no imports from `@modelcontextprotocol/sdk/...` and none from `zod/v3`. The v2 imports look like this:

```typescript
import { McpServer } from "@modelcontextprotocol/server";
import * as z from "zod/v4";
```